A computer science student building a class project clones a sample store assistant and wonders which Claude models it will call if he changes nothing. In Anthropic's commerce-agents repository the defaults depend on the config field. The shopping agent, which a business embeds in its app for customers, has `model` set to `claude-sonnet-5-5`. The merchant agent, which staff use to run the back office, has `model` set to `claude-opus-5-5`. The `memory_model` field, which each role config has, defaults to `claude-haiku-4-5-20251001`. These same three ids are the ones used on the Anthropic API and on gateways, so if his university later routes calls through its own gateway, the values stay as they are.